An IT director at a regional bank runs Claude on a seat-based Enterprise plan. Several research analysts exhaust their seats' included usage before quarterly reports are done, and he wants them to keep going while he caps the cost.

Usage credits let those analysts continue past their limits, and setup on this plan is short. He logs in to the seat-based Enterprise organization as an Owner or Primary Owner and clicks "Enable" in Usage credits. Claude then prompts him to set monthly spend limits, which he can define at three levels: for the organization as a whole, for a seat tier such as Standard or Premium, or for individual members. On seat-based Enterprise plans, the credits are billed when each month ends, based on actual usage.